Two credentials sit in front of an engineer who is wiring up an event-seating planner, and she has to decide which one goes into the container that handles a single wedding's job.

On a self-hosted Claude Managed Agents server, the two differ in how far they reach. The server accepts the environment key, `ANTHROPIC_ENVIRONMENT_KEY`, for every session in the environment. It accepts a work item's secret for that one session only.

A production container runs a single session, so it needs access to that session and nothing more. She passes it the work item's secret and leaves `ANTHROPIC_ENVIRONMENT_KEY` out of it entirely. The secret goes into a file that only the container's user can read, and `ANTHROPIC_WORK_SECRET_FILE` holds the path. The environment key stays with the process that polls for work, outside the session containers.